Claude Platform on Google Cloud has been supported by the Anthropic CLI (`ant`) since version 1.39.0. That release, dated 2026-10-07, added the support as a CLI feature. It shipped in the same version as the `claude-haiku-5-5` model and the `ant auth login --admin` command, which requests the `org:admin` scope.